A pottery studio's kiln assistant is consulted at each firing stage, roughly every half hour. Its long glaze reference is marked for reuse, and the developer added a timer that sends dummy questions in between, hoping to keep the stored copy around until the potter checks in again.

Claude's prompt caching lets a request ask for a one-hour lifetime directly. The setting is the `ttl` key (time to live) inside `cache_control`, and its value is the string `"1h"`. The `type` does not change: it remains `"ephemeral"`. In a raw HTTP request to `claude-opus-5-6` on the Messages API, the marker goes on the last block of the stable prefix, which here is the glaze reference:

```json
"system": [
  {"type": "text", "text": "<glaze reference...>", "cache_control": {"type": "ephemeral", "ttl": "1h"}}
]
```

The response fields `usage.cache_creation_input_tokens` and `usage.cache_read_input_tokens` verify whether hits occur.